**Claude Code v2.1.235 and v2.1.236: refused cross-session messages**

These two versions mark where Claude Code's reporting changes for cross-session messages, which Claude sends to another of your sessions on the same machine. Before v2.1.235, Claude Code reported an oversized message as sent, and the receiving session dropped it unread. Before v2.1.236, sends that went past the recipient's rate limit were likewise reported as sent and dropped unread. Claude Code now refuses these sends in the sender's tool result with `Message too large for cross-session delivery` and `Too many messages to this session just now`.